**Q: If I confirm with Touch ID for Trusted Devices, does Anthropic end up with my fingerprint?**

It doesn't. Trusted Devices is the setting that requires a verified device for Claude Code Remote Control and for Computer access in Cowork, and its biometric checks run on your device through the operating system or browser. That is the same mechanism passkey sign-in uses. Anthropic never receives or stores fingerprints, face data, or any other biometric information.

What gets stored is limited to the device's public key and basic metadata, such as the display name, the platform, and the enrollment time. You can review your enrolled devices in the **Trusted devices** section at claude.ai/settings/account.